Parsing code that expects a `stdout` field in every piece of code execution output from the Claude API will not always find one. Inside a `code_execution_tool_result` block, the output may come with `encrypted_stdout` in the place where `stdout` would be. When the field has that name, the inner result is an `encrypted_code_execution_result`, and a response handler should allow for that form.